The Claude Academy course "Claude on Google Cloud" includes advanced Claude features among its learning objectives. Learners are taught to use vision capabilities, PDF processing, citation generation and prompt caching. These features are part of a course whose overall subject is working with Anthropic models through Google Cloud's Agent Platform, aimed at developers adding AI features to their apps.